Backgrounds and dividers take `#d3d3d3`, named Light Gray, while text and clean backgrounds take `#ffffff`, named White. Accents use the medium gray `#708090`, called Slate Gray, and the primary dark color is `#36454f`, called Charcoal. These four hex values make up the grayscale palette of Modern Minimalist, a theme defined in the theme-factory skill of Anthropic's anthropics/skills repository on GitHub.